A computer science student is sketching a capstone project and needs to know what parts a lone AI agent requires. He also wonders whether a hard task forces him to build several agents.

Anthropic's guide "Building effective AI agents" names three core components of a single-agent system. An AI model serves as the reasoning engine. A prompt defines the agent's role and capabilities. A toolkit of integrations lets the agent interact with external systems and perform specific functions.

Skills add another layer on top of these. They equip the agent with specialized domain knowledge, workflows and best practices that go beyond its base training. According to the guide, this enables one agent to handle complex tasks that might otherwise require multiple specialized agents, so the student can plan a model, a prompt and a toolkit, then add Skills for the difficult parts.